Fatima's nightly script collects every event from an agent thread, and she is unsure how to tell that it has reached the end. Her workaround counts the items on each page and guesses that a short page is the final one.

Claude Managed Agents on Amazon Bedrock gives a direct signal. The response of the beta List Session Thread Events endpoint has an optional string field, `next_page`, which holds an opaque cursor for the following page. The cursor matches the pattern `^page_[A-Za-z0-9_-]+$`, so it starts with `page_`. When no more results exist, the field is omitted from the response.

Fatima replaces her guess with a check for the field's presence:

```python
cursor = body.get("next_page")
done = cursor is None
```

In this Python snippet, `body` is the parsed JSON response. While a cursor is present, she passes it unchanged as the `page` query parameter of the next request.